A team that keeps a version-controlled list of the GitHub repositories Claude can use from Slack may want its pipeline to be the only thing that changes that list. Limiting manual changes doesn't achieve this: people remain able to edit the repositories in claude.ai. No lock exists for the write access list or the read-only list of a Claude Tag Bundle, which Claude Enterprise organizations manage through the Claude Tag API while it is in beta.